A ceramics importer in Auckland needs a website, pays suppliers overseas in other currencies, and wants any advice tied to her real numbers. Three partner statements on Claude for Small Business, Anthropic's set of connectors and workflows, line up with those needs. Wix says it is bringing its website builder and business platform in, so users can build a site and manage their business where they already work. The statement on Airwallex says simple prompts are enough for an owner to accept payments, convert currencies to pay global suppliers, and manage cash flow. As for the numbers, the statement on MYOB says it helps ensure that insights and actions are grounded in the financial and operational records businesses already rely on, with Australian and New Zealand businesses named as the audience.